A product launch can become a social campaign in Canva, and the contact and deal history in HubSpot can supply the material for drafted follow-up emails. Agreements can be prepared with an agent's help and sent through Docusign for review and signature. A drafted job posting can go up on LinkedIn after the user has edited and approved it. Anthropic attributes all four tasks to Claude Duet, its proactive agent app, which does them with connectors and plugins from the Claude Marketplace.